**Q: Our prompts are short, maybe two paragraphs. How could an agent on the Claude API possibly run out of context halfway through a job?**

The prompt is only one thing occupying the context window. Tool definitions consume it too, and so does each `tool_result` block, the block that carries a tool's output back to Claude. Those results accumulate in the history as the turns go by.

That gives a long-running agent two routes to trouble: many tools, which means many definitions, or many turns, which means a growing pile of results. Either can exhaust the available context before the task is complete. Claude Platform has four approaches for managing tool context: tool search, programmatic tool calling, prompt caching and context editing. Prompt caching reduces cost only, not the token count.